Firmware engineers at a drone manufacturer keep their build tooling in Rust and want a command that asks Claude to summarize failed test runs. Their first draft shells out to a script in another language just to make the API call.

Anthropic's Rust SDK removes that detour. It launched in public beta on December 16, 2026, and installs from crates.io:

```bash
cargo add anthropic
```

The SDK calls the Claude API from Rust with typed requests and responses, streaming, structured outputs, retries, pagination, and OpenTelemetry tracing. Streaming lets the summary print as it arrives, and structured outputs suit a report that other tools will parse.

Until version 1.0, minor releases of the Rust SDK can include breaking changes, so the team should review each minor upgrade before merging it into the build tooling.